**Q: Our key endpoint was down, and now the federation issuer in our Claude API organization has `jwks_polling_disabled_at` filled in. What happened, and how do I clear it?**

That timestamp on the beta `BetaFederationIssuer` object means Anthropic's JWKS poller, which fetches the issuer's signing keys, paused polling for this issuer after repeated fetch failures. Fix the upstream JWKS endpoint first. Then re-enable polling by sending this to the issuer update endpoint (POST):

```json
{
  "jwks_polling_disabled": false
}
```

Note that the field you send is `jwks_polling_disabled`, without the `_at` suffix. You may need a Console session for the change if the issuer backs a workload identity federation rule with any scope other than `workspace:developer` or `workspace:inference`.